**Customer-managed key (CMEK): two Safety Cases API symptoms**

A customer-managed key, also called CMEK, can stop the Safety Cases API from completing a message read in a workspace that has one. A message read is a request to read a flagged message. When the key refuses the read, the response is a 400 error whose `error.details.error_code` is `cmek_key_disabled`. The key is also the item to check when a message read returns a 503 error again and again.